Pelanor, which offers an AI-powered FinOps platform for cloud cost management built on Claude, grew its customer base tenfold in six months, according to Anthropic's case study of the company. It went from 5 customers to 50. Those customers spanned enterprises, government agencies and public companies. The case study links this growth to the shift from static dashboards to intelligent analysis of cloud costs.